A protocol writer who needs to describe how adverse events are graded for severity, or how their link to the study intervention is judged, writes that material under subheadings 8.3.3.1 (Severity of Event) and 8.3.3.2 (Relationship to Study Intervention). Both sit beneath a parent heading that stays empty of text. That parent is 8.3.3, "Classification of an Adverse Event", in FDA-Clinical-Protocol-Template.md, the template file included with the clinical-trial-protocol skill in Anthropic's anthropics/healthcare repository on GitHub.